A campaign builder for tabletop games restates the current party details after each tool result, on every step. Now Claude Sonnet 5.5 has begun flagging genuine messages as suspicious text planted in tool output.

The model is trained to resist prompt injection, meaning malicious instructions hidden in content it reads. Text that arrives right after tool results can set off a misread. Three patterns put text there:

- a token countdown that the harness (the code running the tool loop) adds after every tool result
- users sending messages partway through a multistep turn
- instructions or context added after tool results on every step

The campaign builder matches the third, which, like a countdown, can occur on every tool call. An occasional one-turn reminder arrives far less often. If Claude Sonnet 5.5 reacts this way to such a reminder, send it less often.